**Finding your tunnel above the public connectors**

At the top of the Claude Console's server dropdown, before the public connector catalog, sit the MCP tunnels that meet two conditions: they belong to the session's workspace, and at least one of their certificates is active. MCP tunnels are a research preview for reaching private Model Context Protocol (MCP) servers. You open that dropdown from **MCP server** under **MCP servers**. To make the list editable, start a Claude Managed Agents session at `platform.claude.com/sessions` and select **Create new agent**.